A good tool name did not make up for missing documentation in one sample evaluation. The agent approved of the name but reported that nothing explained the tool's capabilities and limitations, and that its one input, `expression`, gave no information about which functions or operations worked. It asked for a list of what is supported, along with examples showing proper syntax. The tool was "calculator", and the comments appear as agent feedback in the Claude Cookbook "Tool evaluation" notebook from September 10, 2025, whose Python code sets the model to `claude-sonnet-4-6`.